The Google Calendar connector, which lets Claude answer questions about your schedule and manage events, is available on every Claude plan: Free, Pro, Max, Ultra, Team, and Enterprise. Team and Enterprise have one extra condition. On those two plans, Google Calendar doesn't appear in a user's connector list until an Owner or Primary Owner enables it for the organization.